# Questions and answers: the tenant administrator's part in Claude for Government readiness

Each Claude for Government organization has readiness checks, a list of what it still needs before its members can use Claude. Several of them involve the tenant administrator.

**Where does a tenant administrator see the steps waiting on them?**
On the tenant Readiness page. It displays every organization's checklist together, and the tenant administrator can clear the steps that wait on them from that page.

**New members of an organization can't send messages. Is that a tenant task?**
It may be. An unfinished **Allocate seats** check means that new members arrive without a seat, which leaves them unable to send messages. The tenant administrator clears it, or the organization that manages the billing account does.

**Can an organization owner lift a spend cap that is blocking requests?**
No. Changing caps is reserved for tenant administrators. **Raise the organization's spend cap** is unfinished when the cap a tenant administrator set cannot cover a request, and all requests from users on a self-managed seat tier are refused until the cap is raised or cleared.

**No client application starts for one organization. Who fixes that?**
Check **Enable a product**. When it is unfinished, the organization has no Claude product enabled (Claude Desktop, Claude Code and Claude for Microsoft 365 are examples), and so no client application can start. Responsibility is shared: the organization owner or the tenant administrator can clear it, and both do so on the Config page.